**Comparison: answering from a wiki versus searching raw documents**

The knowledge-wiki quickstart in anthropics/claude-quickstarts sets two ways of answering document questions side by side. In one, an agent searches the raw documents. In the other, agents on Claude Managed Agents mount a prebuilt markdown wiki read-only, use one session per question, and cite every fact.

The README reports these benchmark results for a small model that uses the wiki:

| Measured against | Result for the small model with the wiki |
| --- | --- |
| A larger model searching raw documents, no wiki | Within a point, at about 1/15 of the price per answer |
| The same small model searching the documents itself | About 3 points better |

The benchmark summary identifies the models only by size. The notebook's recorded run used the default models, which were Claude Haiku 5.5 for the agents that read and Claude Sonnet 5.5 for the lead agent and the raw-documents baseline.

The wiki route carries an upfront cost. Building once came to about $19 on the benchmark's average and about $16 in the recorded run. By the benchmark's figures, that is recovered after about 240 questions relative to the larger model. The notebook measures the same costs on each user's own run.

Prompts for both sides are in the `prompts/` folder. `baseline_system.md` is the baseline analyst's prompt. For the wiki build, `lead_system.md` gives the lead agent the run's standing rules and the report's shape. `analyzer_system.md` and `organizer_system.md` hold the consolidation method, and each ends in an instructions block that the notebook fills when it creates the agents.